A logistics company's developer keeps an internal catalog of Claude activity. Having heard that recurring coding jobs in the cloud never show up in the export, she wrote a check that raises an error if one does. One morning the check fires.

Her assumption was too strict. The catalog draws on the remote session list of the Compliance API, available only to Claude Enterprise organizations, which lists sessions in the cloud. The list omits most runs of Claude Code cloud scheduled tasks, and there is an exception: it can return such a run when the run belongs to a project in the new projects experience.

She should drop the error and store the run like any other listed session. The catalog still cannot treat these runs as complete, because most Claude Code cloud scheduled task runs remain missing from the list.